Attribute-based access control (ABAC) with context-aware policies is the Enterprise-tier permission model in Anthropic's guide "Zero Trust for AI agents". ABAC brings request attributes into authorization decisions, including time, location, data sensitivity and risk score, and it adjusts permissions dynamically based on context. One example the guide gives is restricting an agent to operating hours so that it cannot be exploited outside of them. Enterprise is the tier the guide recommends for most organizations with significant deployments.